**The CarGurus Plugin for Claude: Searching for Cars in Everyday Words**

CarGurus is one of the plugins listed in the Claude marketplace, at claude.com/marketplace/plugins/cargurus. Its listing carries the tagline "Find, buy, and research cars" and an "Add to Claude" link. The plugin covers both new and used vehicles, and its starting point is plain language: a person describes the car they are looking for in ordinary words, and that description is used to find the right one.

Two kinds of description can drive a search of vehicle listings. The first kind is specific criteria, meaning definite attributes of a car or its listing. Price, make, model and mileage are the examples that the listing names. A shopper who has already settled on a budget or a particular model can search on those terms.

The second kind is broader needs, meaning statements about what the car should be good for. The CarGurus listing quotes three examples:

- "cars that are safe in the snow"
- "great family cars"
- "reliable commuter vehicles"

None of these three phrases names a make, a model, a price or a mileage figure. Each one describes a purpose or a quality, and the plugin accepts such a phrase as a basis for searching listings.

Two tools come with the plugin. Their names are `vehicle-listing-detail` and `vehicle-listing-search`. The marketplace page presents them by name under the heading "Tools" and gives no separate description for either one.